**Q: An Entra token from one of our Azure workers ended up in a debug log. It's the one we exchange for Claude API access. What now?**

Disable the federation rule, the Workload Identity Federation resource that matches the token's claims and permits the exchange for an Anthropic access token. Don't count on the token expiring soon. Managed identity workloads need `max_jwt_lifetime_seconds: 86400` on the federation issuer, and a longer accepted lifetime means a leaked Microsoft Entra token can be exchanged for longer. Azure also caches managed identity tokens and offers no way to force an early refresh.

Check how narrowly your rules are written, too. A tight match on `oid`, the managed identity's object ID, limits which identities are able to exchange a token.